**SDK toolsets for browser and computer use: which API carries them**

SDK toolsets for browser use and computer use connect Claude to a browser or desktop that the developer supplies, from Python or TypeScript. Their support, currently in beta, comes through the Messages API. For Managed Agents they are listed as not available. An application that relies on the browser toolset class or the computer toolset class therefore builds on the Messages API, either with the SDK's tool runner handling the agentic loop or with a loop the developer writes.